**Q: We rolled out a few plugins last month and I'd love to know who's actually installing and running them. Is there anything for that in Claude's analytics API?**

There is. The beta organization Analytics API on the Claude platform has an object named `BetaAnalyticsPluginActivity`, which reports install and invocation activity per plugin for a given day. You can also group that activity by a dimension, and the allowed dimensions are the values of `BetaAnalyticsPluginGroupBy`:

```
BetaAnalyticsPluginGroupBy = "product" or "rbac_group_id" or "user_id"
```

For the question of who is using a plugin, `"user_id"` is the dimension that fits. The other two choices are `"rbac_group_id"`, which groups by group, and `"product"`.